Recovering from a Zoom 429 response takes one of two waits. If a `Retry-After` header is present, a daily limit was hit and the client sleeps until that date. Otherwise the delay doubles with each attempt and gains up to 20% random jitter:

```javascript
const delay = Math.pow(2, attempt) * 1000;
const jitter = delay * 0.2 * Math.random();  // 20% jitter
```

After the allowed attempts, 5 by default, the error `'Max retries exceeded'` is thrown. The partner-built Zoom Plugin for Claude implements this in its rate-limits reference as the JavaScript function `callZoomAPI(url, options, maxRetries = 5)`.